A team that has a written description or a finished mockup and wants a working prototype can hand either one to Claude inside Figma. The user types a prompt or copies a design from Figma Design, and the result, as Anthropic's case study describes it, is a fully functional prototype or app that includes responsive behaviors, animations and complex logic. The Claude-powered product that does this is called Figma Make.